**Choosing which event types get previews**

Two kinds of events in a Managed Agents thread stream can be previewed before they arrive: `"agent.message"` and `"agent.thinking"`. A connection gets previews for the types it asks for and for no others, so asking for `agent.message` alone brings no `agent.thinking` preview. A client that wants both repeats the query parameter once per type. On the beta Claude API endpoint `GET /v1/sessions/{session_id}/threads/{thread_id}/stream` (Stream Session Thread Events), that repeatable parameter is `event_deltas[]`.